**Q: I'm new to connectors, so forgive the basic question. If I hook Claude up to Sandstone, can it actually make changes for me, like adding a comment to a legal request, or does it only look things up?**

It can make changes, on one condition: you have to allow it when you connect. With that permission, the Sandstone connector lets Claude create and update three kinds of records on your behalf: requests, tasks and comments. Adding a comment falls within that list. Without your permission at connection time, creating and updating are not available to Claude. Sandstone's Claude marketplace listing describes lookups separately: Claude can look up requests, tasks, documents, companies, people and teams, limited to what you can already see in Sandstone.